When a meeting joined or started through the Zoom Meeting SDK for Unreal acts differently than intended, two lines of checking are advised. One sets the documentation for the Unreal wrapper beside the base SDK's semantics. The other confirms that the token or signature is valid and that the role is aligned. This advice comes from the partner-built Zoom plugin for Claude in Anthropic's knowledge-work-plugins GitHub repository, whose Unreal troubleshooting page files it under "Join/start behavior not matching expectations".